**Annotated listing: reading tag rows from the Usage and Cost Analytics API in Python**

The script below prints December 2026's cost per `cost_code` value across claude.ai projects, chats and Claude Code and Cowork sessions. Reports that include chat and session tags are in beta for eligible Claude Enterprise organizations. Before running it, set `ANTHROPIC_API_KEY` to your Analytics API key.

```python
import anthropic

client = anthropic.Anthropic()

rows = client.beta.organization.analytics.cost.list(
    starting_at="2026-12-01T00:00:00Z",
    ending_at="2027-01-01T00:00:00Z",
    group_by=["tags.claude_apps[cost_code]"],
    limit=1000,
)

for row in rows:
    tags = row.group.tags or {}
    cost_code = tags.get("claude_apps", {}).get("cost_code")
    print(f"{cost_code}: {row.cost.amount} cents")
```

**`group_by`.** Your own tag key replaces `cost_code`, both here and in the final `.get()` call. `claude_apps` stays exactly as written.

**The rows.** Each tag value with usage or cost gets one row, and one more row covers usage that has no value.

**`row.group.tags`.** The two chained lookups mirror the nesting of a row's `group`:

```json
{ "tags": { "claude_apps": { "cost_code": "CC-4410" } } }
```

**`row.cost.amount`.** The unit is cents, which is why the print statement says so.

Two kinds of output deserve care before the numbers go to a ledger. The row without a value can appear even when members are diligent, because some cost has no tag value even for a member who tags all their work. And a value beginning with `anthropic:unknown` isn't one of the tag's values, so it should not be booked as a cost code.